"Dropped" has three triggers in a measured latency search, where each change to a Claude API workload is measured once against the current setup. The change fails the quality bar by more than the noise. Or it fails the limit on the second wait (a wait tracked beside the chosen one) by more than the noise. Or it makes what it targets measurably worse. The status is accompanied by a one-line reason, just as "kept" and "can't tell" are.